**Q: Anyone have a sturdy Python extractor for Claude Sonnet 5.5 replies that mix prose and prompt-requested JSON?**

When structured outputs aren't usable, take the last JSON value. First reject any response whose `stop_reason` is `"max_tokens"`, and gather text from `text` blocks only. Try a parse at every `{` or `[`. After a success, resume at that value's end so nested values aren't counted separately.

```python
import json

def last_json_value(text):
    decoder = json.JSONDecoder()
    last, i = None, 0
    while i < len(text):
        if text[i] in "{[":
            try:
                last, i = decoder.raw_decode(text, i)
                continue
            except json.JSONDecodeError:
                pass
        i += 1
    return last
```

Confirm the result has the fields you expect, and retry once if it doesn't. In testing on Claude Sonnet 5.5, this approach made nearly every response usable and left accuracy unchanged.